A site reliability engineer holds a fresh Zoom access token and has two questions: does Zoom accept it, and does his listening service recover when the line is cut?

The WebSockets runbook in the Zoom plugin for Claude offers a command for each. A basic API probe sends the token as a bearer credential:

```bash
curl -X GET "https://api.zoom.us/v2/users/me" \
  -H "Authorization: Bearer $ZOOM_ACCESS_TOKEN"
```

While forcing reconnect tests, he tails the application logs, putting his own service name in place of the placeholder:

```bash
pm2 logs your-websocket-service --lines 120
```

The runbook states what success looks like. The token and API probes should return JSON, and the WebSocket service logs should show a connect -> receive -> reconnect sequence.